**Claude Science shows sessions nobody remembers starting. Is my export broken?**

*I'm new to the Compliance API. The local session list has extra `claude_science` entries, and one long conversation seems to be split in two. Bug?*

Both are expected. The Claude Science desktop app does background work of its own, such as naming the conversation, and the local session list (sessions on users' machines, for Claude Enterprise organizations) can report that work as separate sessions.

What you see depends on the app version. With newer versions, the separately listed background work includes the reviewer and delegation tracks. With older versions, part of the background work shows up as additional messages within the transcript of the conversation itself.

The split has its own cause: when a Claude Science conversation carries on across certain app updates, it is listed as two sessions.